How long should a maintenance script pause before restarting containers? A developer at a piano-tuning marketplace asks this while automating a storage change for an agent that remembers each tuner's preferences.

On a self-hosted Claude Managed Agents stack under Docker Compose, every change to `files.store`, the file store setting of the Files API (in preview), follows a fixed order. Stop the clients. From a separate terminal, check that no session is `running`. Then wait 1 minute longer than `CMA_SANDBOX_MAX_IDLE`, or 2 minutes if that variable isn't set. An idle limit of five minutes, for example, means a six-minute pause. The wait lets idle sandboxes save their memory store files.

Only after that, in the Compose terminal, come the restart commands:

```bash
docker compose stop sandbox
docker compose up -d --force-recreate cma-server sandbox
```

The same sequence applies the first time the store is set and each later time it changes.